`chat_metrics`, `claude_code_metrics`, `cowork_metrics` and `office_metrics` are the per-product objects in each row of the beta Get Skill Usage endpoint (`GET /v1/organizations/analytics/skills`, Claude Enterprise plan). The claude.ai object counts conversations, and the others count sessions, with Office Agent split by Office product:

```json
"chat_metrics": { "distinct_conversation_skill_used_count": 0 },
"claude_code_metrics": { "distinct_session_skill_used_count": 0 },
"cowork_metrics": { "distinct_session_skill_used_count": 0 },
"office_metrics": {
  "excel": { "distinct_session_skill_used_count": 0 },
  "outlook": { "distinct_session_skill_used_count": 0 },
  "powerpoint": { "distinct_session_skill_used_count": 0 },
  "word": { "distinct_session_skill_used_count": 0 }
}
```